# Four ways an image loses detail before Claude reads it

Claude's vision feature, available on every model through the Messages API, works from the image that the model finally processes. That image can carry less detail than the scene it shows. Consider an engineering drawing sent to Claude Opus 5.6.

**At capture.** A blurry or pixelated scan gives weaker results than a sharp one. Dimension labels and notes have to be readable and large enough.

**At cropping.** Tight framing makes a label bigger, but it can remove the part of the drawing that the label describes. Key visual context should stay in the frame when the only reason for cutting it is larger text.

**At compression.** Lossy formats such as JPEG or WebP in lossy mode discard data to shrink files. Smaller requests can lower latency, but the artifacts can damage model performance, particularly after several rounds of compression. Heavy JPEG settings can leave text hard to read, so the developer opens and examines the exact files that go to the API.

**At resizing.** Claude Opus 5.6 is in the high-resolution tier, with a long-edge limit of 2,576 px and a limit of 4,784 visual tokens (28×28-pixel patches). A larger drawing is downscaled, and small print can suffer. Resizing or cropping in the application, or both, keeps that step under the developer's control.

Resizing also changes geometry. Bounding boxes and points come back as absolute pixel values measured on the resized image, so they match the original only if the drawing was pre-resized or the values are rescaled. These outputs are approximate and need checking before use. Where a silent downscale would break a coordinate workflow, `"oversized_image": "error"` on the image block makes the API refuse the image with an error.